**Q: How can I tell what data actually went into a report from the review-reputation skill in Anthropic's Small Business plugin?**

Check the Sources block, which the skill tells Claude to put at the end of every run. It gives a count per source, names the connector that was actually read on each line, and states failures or caveats after a dash. Here are lines from the skill's example:

```
Yelp (web, partial)           6   — page shows most recent only
Stripe disputes               3
HubSpot tickets               0
```

The connector names follow the business, so a PayPal and HubSpot shop lists those. The skill says the dash matters as much as the numbers, because a missing source looks exactly like a source with nothing bad in it unless it is named.